Volunteers at a community theater correct the notes that their rehearsal-scheduling agent saves. The developer assumes that letting them edit notes still stops them from erasing any.

That assumption fails on Claude Models on Google Cloud (Anthropic managed). The notes are memories in a memory store, and one IAM permission, `memoryStores.update`, authorizes five routes:

```
POST   /v1/memory_stores/{memory_store_id}
POST   /v1/memory_stores/{memory_store_id}/memories
POST   /v1/memory_stores/{memory_store_id}/memories/{memory_id}
DELETE /v1/memory_stores/{memory_store_id}/memories/{memory_id}
POST   /v1/memory_stores/{memory_store_id}/memory_versions/{memory_version_id}/redact
```

Anyone who can create or change a memory can also delete one, redact a memory version and edit the store itself. Both `roles/claude.admin` and `roles/claude.user` include the permission. The developer gives `roles/claude.user` to the two volunteers trusted with deletions, and the rest get `roles/claude.viewer`, which can read memories without changing them.